**The daily renewal of an MCP tunnel's server certificate**

The daily renewal is the recurring process that renews a server certificate issued by the setup component of a Claude Enterprise MCP tunnel. After you have renewed by hand, the last step is to correct whatever stopped the daily renewal or your manual run. Helm installs have two places to look: the logs of the renewal CronJob's failed Jobs, and the `cert-renew` rule in the egress policy. For Docker Compose, the thing to check is the renewal schedule.